The owner of a bookkeeping practice is reading a drafted reply to a prospective client. She asks why it has no line admitting that software wrote it, and why it doesn't compliment the prospect's business to warm things up.

Both omissions follow rules in the speed-to-lead skill from Anthropic's Small Business plugin. The skill tells Claude to write lead replies plainly, as the owner, with no automation disclaimer. It says that a line such as "This is an automated response" undoes the whole benefit.

The skill also bans invented familiarity. Claude is to reference only what the prospect actually wrote. A phrase like "I saw you're doing great work," when nobody looked, is what the skill calls a tell. The bookkeeper's draft therefore deals with the question in the prospect's email and makes no claim to know anything further about them.